**Q: New to this repo. Are there starting files for the skill and tools I need to write when folding a subagent, or do I begin from a blank page?**

A: Anthropic's single-agent-loop-kit supplies templates for both. Its fold step replaces a subagent with a skill, which holds the subagent's knowledge, and with tools, which cover its API calls. For the skill, begin with `templates/skill-template.md`. The step also notes that `/skill-creator` can draft the skill and check it. For the tools, begin with `templates/tool_spec.md`, and use it for each tool you build, so a fold that yields three tools starts from that template three times.